Claude Cowork can pull figures straight out of PowerPoint board decks. A user points Claude at the folder that holds the decks and asks for a number such as quarterly revenue, and Claude extracts it from each deck directly. The files need no preparation beforehand. Given four decks covering Q1 through Q4 2025, for instance, Claude extracts the revenue figure for each quarter and uses those numbers in its analysis.